# Release History: Bedrock, MCP and Workspace Changes in the Anthropic Java SDK, 3.23.0 to 3.26.0

Four releases of the Anthropic Java SDK appeared between 2026-12-16 and 2026-12-21. This account follows their Amazon Bedrock, MCP (Model Context Protocol), Workspace and error code changes in order.

Version 3.23.0 came out on 2026-12-16 and added two caller types for Amazon Bedrock, the IAM user and the root user. Version 3.24.0 carried the same date and gave the Bedrock client support for token counting. It also added two error codes, `organization_mcp_servers_disabled` and `organization_media_urls_disabled`.

Two days later, on 2026-12-18, version 3.25.0 allowed images in MCP tool results. Callers were told to send `mcp-client-2026-11-21` instead of earlier MCP beta headers. The beta types changed with it: an item in `mcp_tool_result` content, which existing code may have assumed to be text, became a text block or an image block. Such code needs a type check on each item before using it.

The 3.25.0 release made two further additions covered here. The Workspace setting `safeguards_storage` gained the value `none`, for zero data retention, and the error code `schema_compilation_rate_limit_exceeded` joined the list.

Version 3.26.0 followed on 2026-12-21 and added the `cmek_not_approved` error code to message creation.

For a project that both counts tokens on Bedrock and receives images from MCP tools, 3.25.0 is the first version that includes the two capabilities together.